Mei types long MCP Inspector commands in zsh all day and keeps a notes file of option names to copy from. She also wants to know which options govern how a scripted call runs, such as its timeout and output.

Those options belong to the Inspector's CLI client alone, selected with `--cli`. The CLI-only flags that control how an invocation runs are `--connect-timeout`, `--format`, `-q` / `--quiet`, `--output`, `--output-format`, `--app-info`, `--advertise-apps`, `--strict`, `--verify`, `--require-digests` and `--completion <shell>`.

The last one addresses her notes file. It accepts `bash`, `zsh` or `fish`:

```bash
mcp-inspector --cli --completion zsh
```

The web and TUI clients do not define any of these flags. The `--cli` argument goes first, because the `mcp-inspector` launcher stops parsing at the first argument it doesn't own and otherwise defaults to the web client.